Session state decides whether a dynamic workflow can be retrieved in Claude Managed Agents (beta). The workflow, the plan an agent writes for a run, is obtained by asking that agent, and three states rule the request out:

- The session is archived.
- The session has had no workflow run yet.
- A run in the session is still open.

In each case the right step is to say that the workflow is unavailable and to rely on whatever events and threads exist. Starting a run to produce one doesn't recover an earlier workflow, since each run has its own.